Ingrid administers her company's GitHub repositories. When a team asked to let an AI fix bugs from their engineering channel, her first question was whether its changes could reach the main branch without passing the review rules she had set up.

With Claude Tag, those rules stay in force. Claude works on its own copy of the code and opens pull requests under its own GitHub account. Because of that, the team's branch protection and review rules apply to its pull requests. When Claude fixes a reported bug, the result is a draft pull request, and an engineer decides whether it merges. Ingrid can tell the team that a fix from Claude Tag goes through their existing protection and review before it lands.